**Q: A response can hold several content blocks. Using the C# SDK, how do I pick out Claude's tool request, and what about turns without one?**

Inside the loop of the Claude API's C# tool runner (beta), call `TryPickToolUse` on each block and keep the first match. When the stop reason isn't `tool_use`, or no such block exists, `continue` and leave the runner's state alone so that the loop exits normally. Otherwise, execute your tool (here `getWeatherTool`) and wrap its output in a `BetaToolResultBlockParam` built from the tool use block's ID:

```csharp
await foreach (var message in runner)
{
    var toolUseBlock = message
        .Content.Select(block => block.TryPickToolUse(out var toolUse) ? toolUse : null)
        .FirstOrDefault(toolUse => toolUse is not null);

    if (message.StopReason != "tool_use" || toolUseBlock is null)
    {
        continue;
    }

    var toolResult = new BetaToolResultBlockParam(toolUseBlock.ID)
    {
        Content = await getWeatherTool.ExecuteAsync(toolUseBlock, default),
    };
    // Next, push the assistant message and toolResult with PushMessages().
}
```